`/tmp/tear-sheet/` is the directory where the S&P Global tear-sheet skill (anthropics/financial-services) tells Claude to write query results immediately while building an Equity Research Tear Sheet. The intermediate files are:

```
/tmp/tear-sheet/company-profile.txt
/tmp/tear-sheet/financials.csv
/tmp/tear-sheet/segments.csv
/tmp/tear-sheet/valuation.csv
/tmp/tear-sheet/consensus.csv
/tmp/tear-sheet/earnings.txt
/tmp/tear-sheet/peer-comps.csv
```

`financials.csv` holds raw values, `valuation.csv` holds multiples and `consensus.csv` holds estimates. `segments.csv` is skipped if no segment data is returned. Stock performance data gets no intermediate file and goes directly into the document.